Three months after giving her developers an AI coding agent, engineering director Hana is asked by her leadership whether people are keeping what it writes. She has anecdotes and wants numbers.

If the agent is Claude Code on a Claude Team or Enterprise plan, usage analytics provide them. This admin control, announced by Anthropic on August 20, 2025, lets admins view Claude Code analytics in Claude. The metrics include lines of code accepted, suggestion accept rate and usage patterns. Hana, or her plan's admin, can look up the lines of code accepted and the suggestion accept rate to answer the question about kept work, and can use the usage patterns to describe how the team works with Claude Code.